**"Chat + Claude Code" is missing or full when reassigning a member**

An admin on a legacy Claude Enterprise plan may try to move a member to Chat + Claude Code and not find it among the choices. That happens when the plan holds zero seats of that type, and the fix is to buy one before reassigning. When such seats exist but every one is taken, a prompt to purchase a seat appears. The missing choice comes from a rule that the **Tier** dropdown displays only seat types the plan owns.